A radiologist is designing a trial of an imaging procedure and doubts that a protocol format built around treatments fits her work, since she isn't giving anyone a pill. The NIH/FDA protocol template in Anthropic's Clinical Trial Protocol skill, found in the anthropics/healthcare GitHub repository, defines the thing being tested broadly. Section 6, "Study Intervention," says the study intervention may be a drug (including a biological product), an imaging intervention, or a device subject to regulation under the Federal Food, Drug, and Cosmetic Act that is intended for administration to humans or use in humans. Approval status doesn't narrow the definition: the intervention may have been approved by the Food and Drug Administration (FDA) or may not yet have been. Imaging interventions are named outright, so she describes hers under the Section 6 subheadings.